Noor, a backend developer, finds that she can't change or remove the "Build server" connection that her company put in Claude Desktop. Her administrator is puzzled by the opposite case: a teammate's connection to the same server has settings that the company never delivered.

Both follow from how Claude Desktop treats managed SSH connections, the ones an administrator adds with `sshConfigs`. In the app, users can add their own connections, but they can't edit or delete a managed one. Noor can therefore create a separate connection of her own next to the company's.

There is one exception outside the app's controls. A connection with the same `id` in the user's own Claude Code settings replaces the managed one. If the company's entry has `"id": "build01"` and the teammate's own Claude Code settings define `build01` too, his version takes its place.